Customers of a car-rental chat see a blank bubble where the reply should be. Later, when the app swaps in a different set of tools at checkout, the request fails outright. Both problems began with the move to Claude Haiku 5.5.

Claude Haiku 5.5 launched on October 7, 2026 with adaptive thinking on by default. A response can therefore begin with `thinking` blocks, and their text is omitted unless `thinking.display` is set to `"summarized"`. The app displayed the first block, so it should check block types before rendering.

The checkout failure has a related cause. On Claude Haiku 5.5, a request that sends thinking blocks back after a change to `system`, `tools`, or earlier turns can return a 400 error. The developer keeps those three unchanged in requests that send thinking blocks back.